An astronomy app has two Claude-powered parts whose cost needs to come down: a chat feature driven by a fixed prompt, and a star-lore wiki that Claude generates from a pile of articles. The developer intends to edit each one and keep whatever scores better.

A noise bar comes first. Before round 1 of a cost-reduction search, the question "how big must a delta be to be believed?" needs a number, taken from repeat runs of the unchanged config. For the fixed prompt, those repeats supply the bar.

The wiki needs one more control, because it is a stochastic generation: two builds from identical inputs can differ. The developer runs a no-change rebuild, regenerating the wiki with nothing edited, and measures build variance before judging any edit. Otherwise a lucky or unlucky build could be mistaken for the effect of a change.